"Can I stop anything from touching our lockfile by watching it?" asked Mei, a release manager. She planned a script that would notice a modification and veto it by returning `continue` set to false.

That plan won't work with Claude Code's FileChanged hook, the event that runs when a watched file changes on disk. FileChanged hooks have no decision control, so nothing they return can prevent the change from happening. From the hook's JSON output, Claude Code takes two fields: `watchPaths`, which updates the dynamic list of watched files, and `systemMessage`, a note shown briefly in the terminal during interactive sessions. The `continue` field is thrown away.

Mei can still use the hook to react, for instance by returning a `systemMessage` saying the lockfile was modified, but she shouldn't treat it as a gate.